**Q: I assumed that logging in to an app with Claude means the app can read my conversations. I have a lot of project work in there. Is that right?**

That assumption is wrong. An app you sign in to with your Claude account doesn't get your Claude chats, your projects, your files, or Claude's memory. On Team and Enterprise plans, where signing in to other apps with Claude is in beta, what passes to the app is an ID, a record of when and how you last logged in to Claude, and your name and email address if the app requests them. Your project work and conversations are not among the things the app receives through the sign-in.